A developer for a property management firm notices that when a tenant call begins, his app learns of it but has no join link or settings on file to display. The partner-built Zoom plugin for Claude, in its "Meeting Details with Event Subscription" guide, recommends fetching meeting details first through the REST API. The reason is to have context before webhook events, Zoom's real-time notifications, arrive. In the guide's flow, the app calls `GET /meetings/{meetingId}` and stores the topic, host, settings and `join_url`. Later events update that record. When a meeting wasn't fetched beforehand, the guide's sample can only create a minimal record marked `webhook_only`. The guide also recommends implementing retry logic, because REST API calls may fail transiently. Its sample for this makes up to three attempts by default.